**Q: Our controller is out this month. If I follow the close-management skill in Anthropic's finance plugin step by step, that counts as financial advice and we can skip a professional review, right?**

No. The close-management skill, which belongs to the finance plugin in Anthropic's knowledge-work-plugins GitHub repository, opens with a notice marked Important: "This skill assists with close management workflows but does not provide financial advice. All close activities should be reviewed by qualified financial professionals." The skill supplies a month-end close checklist, task sequencing and dependencies, and status tracking. Its notice covers all close activities, so the entries, reconciliations and statements produced during the close should still be reviewed by someone qualified.